On Monday an operations engineer named Sefu learns that the database holding agent transcripts was unreachable for a while over the weekend. No user complained and the chats kept going, yet some stored transcripts have missing stretches.

This matches how the Claude Agent SDK for TypeScript treats a `SessionStore`, the adapter passed as `options.sessionStore` that mirrors a session's transcript to a backend such as S3, Redis or Postgres. New entries are written through the store's `append()` method. When `append()` fails, the failure is logged and surfaced as a stream error message, but it never blocks the conversation. Users carry on while the mirrored copy develops a gap.

Since nothing stops when a write fails, the gap stays silent unless someone is watching. Sefu's fix for production is to monitor for these `append()` failures, in the logs or as stream error messages, so that gaps get noticed.